**I fire off several Claude API subagents at once, all starting with the same long document, and prompt caching is on. Why does none of them get a cache hit?**

Timing is the cause. Prompt caching lets later requests skip reprocessing a prefix that an earlier request sent, but the cache entry isn't ready until the first response begins. Subagents launched at the same moment all arrive before that point, so each one reads the shared document uncached. There are two fixes. You can pre-warm the shared context so that the cache entry exists before any subagent starts. Alternatively, send one subagent first and launch the rest once its reply starts streaming; there is no need to wait for that first reply to finish.